**Every turn drags along all the old results**

Oleg's research agent on the Claude API runs for dozens of turns, and bulky search results pile up in the conversation. He plans to delete old messages in his own code.

Server-side context editing, which clears old tool results or thinking, and compaction are made for this. A client-side prune at natural boundaries is an option only on models that don't run the preserved thinking check; on models that do, a client-side edit to earlier turns also invalidates later thinking. Every edit breaks the prompt cache from that point on.

These levers should be skipped when loops are short or the cleared content is still needed. In the August 2026 Claude Cookbook cost-optimization guide, a six-turn loop peaked near 15K tokens, below compaction's 50K trigger floor, so compaction never fired and cost stayed about the same.